The smallest improvement a developer would act on works as a threshold in `/claude-api hillclimb`, the workflow that iterates on a Claude-powered app against a fixed eval. The eval's noise floor (the paired-difference confidence interval half-width on the target metric) must not be larger than this threshold, or a useful win stays undetectable. A failed comparison should be raised before the first round, not after five, along with three remedies: more reps, more cases, or a finer-grained metric.